**Q: New here, using Claude Code on my work laptop. `/sandbox` says "Sandbox settings can't be changed here", and `/status` lists `Enterprise managed settings`. Is there something I should fix on my end?**

This one goes to your admin. The `/sandbox` command changes Claude Code's Bash sandboxing settings, and it stops with `Sandbox settings can't be changed here` when `sandbox.enabled`, `sandbox.autoAllowBashIfSandboxed`, or `sandbox.allowUnsandboxedCommands` is set in managed settings or with the `--settings` flag. When the **Setting sources** line of `/status` lists `Enterprise managed settings`, an admin needs to change those keys.

Send your admin the error text and the three key names. The other case, where the line lists `Command line arguments`, is the one you fix by removing the keys from the `--settings` flag and restarting Claude Code.